Pensive, a maker of AI teaching assistants for higher education, uses Claude for the majority of its product features. According to Anthropic's case study, the company evaluated multiple AI models before settling on Claude, and it based the decision on performance in educational contexts. Co-founder Yoonseok Yang summed up his view this way: "Claude is consistently the most accurate and reliable model in quality and cost." The versions named in the case study are Claude 3.5 Sonnet and Claude 3.7 Sonnet.